Advisor pairings on the Claude Platform need a fresh evaluation whenever a new model is released. A pairing joins an executor, which runs the agent loop, with a stronger advisor reached through the advisor tool (beta). Its value rests on two quantities: the capability gap between the two models and the ratio of their prices. A release moves both. A measurement taken with one pair, such as Claude Opus 5.5 and Claude Fable 5.1, describes that pair, so repeat it at each release.